After a user describes a reusable process and asks Claude to package it, the result is a full structure that works immediately once added to the user's Claude Skills library. It has two parts. Supporting reference files hold material for Claude to consult, such as checklists or catalogs. One main instruction file sets out when the Skill activates and how, and that file is named SKILL.md. Claude can produce and use this structure when code execution and file creation is enabled.